To give Claude tools for a company's own REST, SOAP or GraphQL API, or for its PostgreSQL, MySQL or SQL Server database, a user can let AnythingMCP do the generation. This Claude marketplace plugin accepts a pasted database connection string, Postman collection, GraphQL endpoint, WSDL or OpenAPI/Swagger URL. It then produces the tools, the schemas and the auth, so the user does not write a connector by hand.